**Editing a Claude Tag host rule without resending every field**

A caller who wants to adjust part of a Bundle's allow or block entry for hosts can send only the fields that should change. Omitted fields keep their values, even those nested inside `match`, and the entry's identifier stays the same. The exception is a new `action`, which has to arrive together with `ports`, `methods`, and `path_patterns`. In the beta Claude Tag organization API the entry is a Bundle Domain, and this partial edit is the Update Bundle Domain endpoint:

```
POST /v1/organizations/claude_tag/bundles/{bundle_id}/domains/{domain_id}
```